**A colleague attached an Excel workbook in Chat in Claude Desktop and Claude couldn't read it. We're on Claude for Government. Is there some admin toggle I'm missing?**

Check **Advanced file analysis in Chat** on the admin portal's **Config** page. It is on by default and lets Claude run code in a sandbox for data analysis in Chat. Without it, Claude can't read Word, Excel, or PowerPoint files that members attach in Chat or keep in a skill.

It also depends on two other settings: **Shell commands** and **Chat in Claude Desktop** must both be on for it to take effect.

There is one exception. From November 10, 2026, turning it off has no effect for members whose settings give them Cowork in Claude Desktop 4.29.0 or later.